A 400 error while continuing a paused Claude web search turn can be caused by a missing resumption token. Ordinarily, a `pause_turn` response from the Claude API is continued by resending the paused assistant message unchanged. Under one beta feature, the response's resumption token is what continues the turn, and a follow-up request that has the feature enabled without a token may be rejected. That feature is Resumable Messages.